# Worked Example: One Run of the Zoom Plugin's Nightly Warehouse Export

The Zoom plugin for Claude shows, in its Usage Reporting & Analytics guide, a job that loads Zoom meeting data into a data warehouse every day. Two pieces of code are involved: an export function and a schedule built on the `node-cron` package.

```javascript
async function exportToDataWarehouse(fromDate, toDate) {
  const meetings = await getAllMeetings(fromDate, toDate);
  
  // Transform for BigQuery/Snowflake
  const records = meetings.map(m => ({
    ...m,
    _ingested_at: new Date().toISOString(),
    _source: 'zoom_api'
  }));
  
  // Send to warehouse
  await bigquery.dataset('zoom').table('meetings').insert(records);
}

const cron = require('node-cron');

cron.schedule('0 1 * * *', async () => {
  // Run at 1 AM daily
  const yesterday = new Date(Date.now() - 24 * 60 * 60 * 1000);
  const from = yesterday.toISOString().split('T')[0];
  const to = from;
  
  await exportToDataWarehouse(from, to);
  console.log(`Exported data for ${from}`);
});
```

At 1 AM the expression `'0 1 * * *'` triggers the callback. It subtracts 24 hours from the current time to get `yesterday`. Suppose the ISO string for that moment begins with `2024-01-15T`. Splitting on `'T'` and taking the first part gives `2024-01-15`, and that date serves as both `from` and `to`.

Next, `exportToDataWarehouse` retrieves that day's meetings through `getAllMeetings`, a helper that the guide calls without defining. Every meeting gains an `_ingested_at` ISO timestamp and the label `_source: 'zoom_api'`, a shape intended for BigQuery or Snowflake. The records are inserted into the `meetings` table of the `zoom` dataset, and the job logs `Exported data for 2024-01-15`.

This job exports meeting records. The same guide notes that Zoom meeting and webinar reports are available for 12 months, whereas participant reports are available for 1 month after the meeting ends.